A travel-planning bot once ignored its flight-lookup tool too often, so the developer added a line in capitals to the system prompt. After a switch to Claude Opus 4.6, the bot looks up flights even when a user only asks what to pack.

The old problem was undertriggering, where a tool or skill is used too rarely. The new one is overtriggering. Claude Opus 4.5 and Claude Opus 4.6 are more responsive to the system prompt than previous models, so wording designed to push an older model toward its tools or skills might now push too hard.

The fix is to soften the aggressive language. A line that begins like this:

```text
CRITICAL: You MUST use this tool when...
```

can become ordinary phrasing:

```text
Use this tool when...
```

The developer completes the sentence with the actual condition, such as a user asking about flight times.